"Invalid or expired Registry JWT token" is an authentication error from the MCP Registry, the preview service that hosts metadata for Model Context Protocol (MCP) servers. The fix is to re-authenticate with the `mcp-publisher` CLI. For a publisher using GitHub-based authentication, that means repeating the login command:

```bash
mcp-publisher login github
```

The command prints a code to enter at `https://github.com/login/device` and reports "✓ Successfully logged in" once the application has been authorized.